# How to list skill security scan overrides with the Claude compliance activity feed

An administrator can allow a version of a skill despite the verdict of its security scan, and that allowance can be revoked. The Claude API reports both events as `claude_skill_security_scan_override_updated` in `GET /v1/compliance/activities`.

1. Request the skill type and the plugin type together. A skill that works as a plugin is recorded as `claude_plugin_security_scan_override_updated` instead, so a filter on the skill type alone leaves those skills out.

```
GET /v1/compliance/activities?activity_types[]=claude_skill_security_scan_override_updated&activity_types[]=claude_plugin_security_scan_override_updated
```

2. Keep paging until `has_more` is `false`.

3. On each `claude_skill_security_scan_override_updated` activity, read `action` first. Its values are "allowed", "revoked" and "unspecified". The companion field `revocation_reason` is "admin", "superseded" or "unspecified".

4. Tie the decision to a scan and a version. `scan_id` identifies the scan, and `skill_version` is the version that the decision applies to, as the security scan reported it.

5. Identify the skill with care. `skill_id` is null when it could not be looked up. The optional `skill_name` holds the skill's SKILL.md name, as on the other skill activities.

6. Add `allowed_at`, `allowed_by_user_id` and the `scan` object where they are present; all three are optional.

The plugin substitution extends to two more activity types. If the same report also covers new versions and changes to the version that members get, pair `claude_skill_version_created` with `claude_plugin_version_created`, and pair `claude_skill_served_version_updated` with `claude_plugin_served_version_updated`.